# Intake form for a support desk: first questions about self-hosted Claude Managed Agents

An internal desk that supports self-hosted Claude Managed Agents can sort most tickets with four questions.

**Question 1: Does the requester's organization have the product?** Access is requested through the Anthropic account team. Someone who belongs to a Claude Console organization that already has access signs in to the Claude Console and switches to that organization.

**Question 2: Which release is running?** Troubleshooting begins by confirming that it is the latest one. Skip this check when the requester is partway through an upgrade or a rollback.

**Question 3: Which log shows the failure?** The migration log records the database schema change that runs before the servers start, and the server log records what happens after that. Docker Compose users print both from the directory that holds `docker-compose.yml`:

```bash
docker compose logs migrate cma-server
```

Kubernetes users look up the server Deployment's name first, because the migration Job carries that name followed by `-migrate`:

```bash
server=$(kubectl -n cma-server get deployment -l anthropic.com/role=server -o jsonpath='{.items[*].metadata.name}')
echo "$server"
kubectl -n cma-server logs job/$server-migrate
kubectl -n cma-server logs -l anthropic.com/role=server --prefix --tail=20
```

All four lines run in one terminal. If `echo` prints nothing, ask the requester to check that `kubectl` points to the right cluster. The last command shows only the end of each server's log, so ask for `--tail=-1` when the whole log has to be searched.

**Question 4: Does the log contain `has invalid keys`?** The desk can answer this one directly. A line such as `'server' has invalid keys: {setting}` says that the release being started has no setting by that name. The requester deletes the setting and runs the same command again. For a Kubernetes installation, point them to `server.config` in the server values file.